**Q: From a security review angle: is it correct that just one Renewal Watcher worker ever reads the contract documents?**

Correct. The Renewal Watcher template in anthropics/claude-for-legal treats contract text, counterparty messages and comments in the CLM (contract lifecycle management system) as untrusted input, and it uses three-tier isolation to contain them. Only the `repo-reader` worker touches untrusted documents. Its tools are limited to `Read` and `Grep`. Its connectors are ironclad and gdrive, both read-only, with imanage off by default. What `repo-reader` returns is length-capped, schema-validated JSON. The other two tiers, `deadline-calculator` / orchestrator and `alert-writer`, do not touch untrusted documents and have no connectors.